**Claude answered my first question. What's the Rust one-liner for asking "and its population?" with the earlier turn kept?**

Chain `add_message` twice on your params in the beta Anthropic Rust SDK. The method accepts the message Claude returned as well as a fresh user message:

```rust
let message = client.messages().create(&params).await?;
let params = params
    .add_message(message)
    .add_message(MessageParam::user("And its population?"));
let message = client.messages().create(&params).await?;
```

Here `client` is an `anthropic::Client`, and `params` is the `MessageCreateParams` from your first request. Inspect the reply before you append it, because three kinds should not be added: one that is empty, one that was refused, and one that was cut off in a tool call.